A comprehensive, cited answer drawn from both the web and a user's relevant connected tools takes Claude some time to assemble. The usual wait is 5 to 15 minutes, and 45 minutes is the upper end for a complex investigation, with the searching carried out in the background. The feature that does this is called Research, and a user switches it on by opening the (+) menu in Claude's chat bar.